**What the Claude API reports about each role**

For every role that a Claude Enterprise organization lists through `GET /v1/organizations/rbac_roles`, the Claude API supplies an identifier, a name, an origin and two timestamps. The creation time is in `created_at` and the time of the last update is in `updated_at`, both written as RFC 3339 datetime strings. The identifier is `id`, the name is `display_name`, and the built-in or custom origin is `source`. A `type` field fixed at `"rbac_role"` completes the object, which is called RBACRole. The RBAC Roles API serves Claude Enterprise only.